**I've built supervisor-style agent systems before. My understanding is that Anthropic describes a design where the supervisor hands work to specialists, and the specialists then run analyses in parallel. Have I got that right?**

Yes. Anthropic's Building Effective AI Agents guide calls this hybrid pattern "hierarchical systems with parallel processing." A supervisor agent delegates to specialist agents, and the specialist agents are the ones that coordinate parallel workflows. The guide illustrates it with financial risk assessment: a supervisor might delegate to a credit risk agent, a market risk agent and an operational risk agent. Each of those three runs parallel analyses within its own domain. The hierarchy supplies the delegation, and the parallel work happens at the specialist level.